Edits to existing agents reach the Claude API after each merge, but a new file under `environments/` produces nothing. That pattern points to a CI command that omits its path argument: without one, the `ant` CLI's `ant apply --yes` looks solely at files listed in its lockfile, `claude-lock.json`, and passes over additions. The remedy is to name the project directory in the post-merge step on the default branch.

```bash
ant apply --yes    # tracked files only
ant apply --yes .  # includes newly added files
```